Update Bundle Plugins, the request in the Claude Tag API that replaces a Bundle's `plugin_ids` list, has a size cap whenever it adds a plugin. An added plugin is one that the Bundle doesn't already hold. Such a request may carry 200 distinct IDs at most, and going over returns `400` with `plugin_limit_exceeded`. The cap applies only to requests that add, so a list above 200 can still be sent back as it is or with entries removed. The Claude Tag API is in beta for Claude Enterprise organizations only.